**Q: We're choosing between cloud and self-hosted sandboxes for our agents, and our skills currently sit in GitHub under `.claude/skills`. Does that affect the decision?**

It does. In Claude Managed Agents (beta), repository skill discovery, meaning the scan of a mounted repository's root `.claude/skills` directory at session start, runs in cloud sandboxes. Self-hosted sandboxes don't support GitHub repository resources, so a session there can't mount the repository through `github_repository`, and its skills can't be discovered that way. If loading skills directly from GitHub is part of your plan, run those sessions in cloud sandboxes.